**Does Claude start digging into accounts as soon as it has my meetings for the Common Room weekly brief, or do I get a chance to fix the list?**

You get a chance to fix it first. The Common Room plugin's `weekly-prep-brief` skill instructs Claude to show you the meetings it found before doing any research. Each meeting is shown with its company, day, time and attendees, and Claude asks whether anything is missing or should be excluded. If a call is absent from the list, you can add it at that point, and if one doesn't belong in the brief, you can drop it. Research covers the confirmed meetings.